Devon already runs a back-end job that talks to Zoom with an app credential and no user sign-in. He would like to reuse that setup so the Zoom plugin for Claude can call Zoom's MCP tools, and asks whether it will do.

The plugin's `zoom-mcp` skill says not to count on it. It warns against relying on Server-to-Server OAuth as a supported MCP auth model in this plugin. The documented execution path for Zoom MCP tool use is a Zoom **General app** with **user-level OAuth**. Devon should therefore use a General app, obtain a user OAuth access token, and give it to the bundled connector:

```bash
export ZOOM_MCP_ACCESS_TOKEN="your_zoom_user_oauth_access_token"
```

The placeholder value itself names the kind of token expected, a Zoom user OAuth access token.